**Troubleshooting: beta features in the Claude Rust SDK**

These entries apply to the `anthropic` Rust crate (itself in beta) when calling beta features of the Claude API, using server-side refusal fallbacks as the example. That feature lets the API continue on a fallback model after the requested model refuses.

*The params type doesn't fit `client.beta().messages()`.* Check where `MessageCreateParams` was imported from. The beta endpoint takes the types in `anthropic::types::beta::messages`. Most of them are easy to spot by their `Beta` prefix, as in `BetaMessageParam`. `MessageCreateParams` is an exception: its name is identical in both modules, so an import from `anthropic::types::messages` looks correct but brings in the non-beta type. Import it from the beta module.

*A beta field is set, but the beta header is missing.* The SDK doesn't derive headers from the fields you fill in. Calling `.fallbacks(...)` sets the field and nothing more. Name the beta explicitly with `add_beta()`; for fallbacks the name is `server-side-fallback-2026-07-01`.

A request with both problems fixed:

```rust
use anthropic::types::beta::messages::{BetaFallbacksParam, BetaMessageParam, MessageCreateParams};

let client = anthropic::Client::from_env()?;
let params = MessageCreateParams::new("claude-opus-5-6", [BetaMessageParam::user("Hello")], 16000)
    .add_beta("server-side-fallback-2026-07-01")
    .fallbacks(BetaFallbacksParam::Default);
let message = client.beta().messages().create(params).await?;
```

*The reply contains thinking or tool calls from the model that refused.* Look for a block where `block.kind() == "fallback"`. Any thinking and tool calls ahead of it were produced by the refusing model. Strip those out of `message.content` before you call `tool_uses()` or `add_message()`, and leave the `fallback` block in place.